**How to set up the Enterprise Search plugin**

These steps install Enterprise Search, Anthropic's plugin for searching a company's tools from one place, and lead to a first search and a first digest.

**1. Add the marketplace and install the plugin.** The first command adds the `anthropics/knowledge-work-plugins` marketplace, and the second installs the plugin from it.

```bash
claude plugin marketplace add anthropics/knowledge-work-plugins
claude plugin install enterprise-search@knowledge-work-plugins
```

**2. Connect your tools.** Every tool that the plugin searches is an MCP connection, so you widen what Claude can search by adding more of them in your MCP settings. The plugin's README recommends beginning with chat, email and cloud storage. A wiki, a project management tool and a CRM can follow as needed. Results become more complete as more tools are connected.

**3. Run a search.** The `/search` command, invoked as `/enterprise-search:search`, covers all connected sources in one query. Replace the bracketed text with your own question.

```
/enterprise-search:search [your question here]
```

One example from the README asks about a project:

```
/enterprise-search:search what's the status of Project Aurora?
```

**4. Request a digest.** The plugin's only other command is `/digest`, invoked as `/enterprise-search:digest`. It generates a daily or weekly digest of activity across all sources.

```
/enterprise-search:digest --daily
```

**5. Extend coverage when you need it.** To bring another tool within reach of your searches, return to your MCP settings and add it as a further connection.